The owner of a small fabrication shop is about to type her margin rules into a setup conversation. She pauses and asks who at the plant could read them afterwards, and whether they are encrypted.

The Claude for Manufacturing plugin states this trade-off openly. Its profile route for commercial rates, the route for anyone who cannot set an environment variable, including every Cowork user, stores the rates as plain text in the plant's Claude memory. They are readable by anyone at the plant with access to that memory. The `onboarding` skill says so before asking for the numbers, so the person answering knows where they go. If she runs the plugin in Claude Code, she can instead set environment variables such as `MFG_MARGIN_RULES`, the stricter route, which wins whenever it is set.